**From over a week to under 72 hours**

Fully staffing a new fulfillment center once took more than a week for one major logistics company; with AI agents it took less than 72 hours. The agents were powered by Claude and came from Fountain, the frontline workforce management platform that counts the logistics company as a customer. The figures come from Anthropic's customer case study on Fountain.